**Q: My script handles `unsupported_charset` and `sandbox_egress_restricted` from Claude's marketplace archive validator. Those are the only two ways it can fail, right?**

No. Those are the two codes specific to Validate Plugin Marketplace Archive (`POST /v1/organizations/plugin_marketplaces/validate_archive`), the Claude API endpoint that checks a zipped plugin marketplace. Like any method, it can also return the API's general HTTP errors, so your script needs a fallback branch.

The upload has its own failure cases as well. A file part without a filename, a second archive part, or any other form field gives a 400, and an archive over 32 MB gives a 413. The endpoint belongs to the Plugins API, which is for Claude Enterprise organizations only, excluding Claude Platform (Claude Console) organizations and any with HIPAA readiness enabled.